# Decision guide: when may a privacy-legal skill read another matter's files?

The matter-workspace skill in the privacy-legal plugin (Anthropic's claude-for-legal repository) stores each client matter in its own folder under `matters/`. Whether a skill may look beyond the active matter's folder depends on the `Cross-matter context:` flag in the practice-level CLAUDE.md, the plugin's practice profile. These questions lay out the rules.

**1. Is the flag `off`?**
That is the default. The skill's instructions say that a skill working in matter A then **never reads** files in `matters/B/` for any other `B`. They call this "the confidentiality guarantee the setting exists to provide."

**2. Is the flag `on`, with no request from the user to look across matters?**
Only the active matter is loaded. Turning the flag on does not change that default.

**3. Is the flag `on`, and has the user explicitly asked for a cross-matter view?**
A skill may then read files across matter folders. The example request given is "compare our position on liability caps across the last five vendor matters".

**4. What does the individual matter's file say?**
Each matter.md ends with Notes on confidentiality. For a heightened or clean-team matter, the notes give the reason for that level, state who may see the matter files, and record whether cross-matter context is permissible even if it is globally on.

**5. Who judges whether cross-matter access is appropriate?**
The matter-workspace skill does not make that judgment; it reads the flag and obeys. Its role is similarly narrow for outputs. It tells the substantive skill which folder is active, not what to put in it, and the substantive skill decides where to write.